**Checking my memory: Anthropic's Design plugin suggests 5-8 people for a usability test, the same as for interviews. Right?**

Correct. In the user-research skill of the Design plugin, which lives in Anthropic's knowledge-work-plugins repository, usability testing has a sample size of 5-8 participants, and user interviews have the same range. The two methods differ in purpose and duration. Usability testing is listed as best for evaluating a specific design or flow and takes 1-2 weeks. User interviews are listed as best for a deep understanding of needs and motivations and take 2-4 weeks. A team that wants to evaluate one particular flow would therefore, by the skill's numbers, plan usability testing with five to eight participants over one to two weeks.